A chief operating officer at a logistics firm has work spread across staff, AI agents and a dozen business systems, and she wants one place to run a project from the first plan to the final result. While browsing the Claude Marketplace, she finds Asana, listed there as an agentic work management platform powered by Claude.

The listing describes Asana as "the operating system for human-agent teams." A human-agent team is one where people and AI agents share the work. According to the listing, enterprises use Asana to run critical work across people, AI agents, and business systems, from plan to outcome. The listing's stated aim matches her question: getting people and AI agents working as one team on an organization's most critical work.